# Worked example: from a Drive file to a shared one-pager

A product manager wants a visual summary of a launch plan stored in Google Drive. She works in the unified Claude experience, where chat and Claude Cowork share one conversation. It's offered on Pro, Max, and Ultra plans and on Team and Enterprise plans that have **Chat and Cowork unified** turned on.

**Giving Claude the source material.** She connects Google Drive under **Customize > Connectors** (claude.ai/customize/connectors). Had her sidebar shown **Plugins** or **Explore** instead, she would have connected it there. Connected apps, such as Drive, Gmail, Microsoft 365, and Slack, are available to Claude during a task for looking up files and messages. She asks Claude to find the launch plan in her Drive and summarize its main points.

**Checking the sequence.** To see how the milestones relate, she asks for a diagram. Claude can build charts, diagrams, and interactive visuals in the conversation, so the diagram appears there.

**Making the shareable piece.** Next she writes, "Make a one-page visual summary of this launch plan." One-pagers are among the things Claude Design creates, along with visuals, mockups, and prototypes meant for sharing with others. Claude lays the plan out on a single page for her to review.

**Revising and sending.** Two ways of editing are open to her, and she uses both. She fixes a label herself, then tells Claude to move the timeline to the top. When the page is ready, she can share it by link or export it. Decks made with Claude Slides and documents made with Claude Docs offer the same choices for editing and sharing.